**Q: I've been keeping my Claude Agent SDK server small because every custom tool's schema eats context on every turn. Is that how it works?**

That holds only when tool search is disabled. Tool search, which loads tools on demand, is on by default in the Agent SDK and defers SDK MCP tools, the ones on a server built with `createSdkMcpServer` (TypeScript) or `create_sdk_mcp_server` (Python). Claude sees each tool's name in a compact list and loads that tool's full schema on demand.

With tool search turned off, your concern applies: every tool in the server's `tools` array consumes context window space on every turn. In TypeScript, `alwaysLoad: true` keeps a tool's full schema in the initial prompt.